`ANTHROPIC_AUTH_TOKEN` and `apiKeyHelper` are ways of supplying credentials to Claude Code. On a computer that has no Claude Enterprise sign-in, a session authenticated with either one is not eligible for the HIPAA configuration. The developer can keep using Claude Code there, but the configuration takes effect only with a Claude Enterprise account and a direct connection to the Claude API.